The admin panel of a code-migration service has a toggle labelled "spending limit on/off". The developer plans to lift the limit during a rush and switch it back on afterward for the same job.

That toggle can't work with Claude Managed Agents (beta), because removing a session's budget is one-way. A budget is the session's cap on list cost, and passing `"budget": null` removes it. A non-null `budget` is accepted only on a session that currently has one. Two things follow: a removed budget can't be re-added, and a session created without a budget can't be given one later.

For temporary headroom, replace the cap with a higher `max_list_cost` instead. The session keeps its budget, so the cap can be lowered again as long as the new value is strictly greater than the consumed list cost. Any migration that may need a limit should be created with one.